**Q: If month-end-prep finds a duplicate charge in my accounting software, will it just void it for me?**

A: No. One of the approval gates in the `month-end-prep` skill, part of Anthropic's Small Business plugin, reads: "Never void or modify a ledger transaction directly." The ledger is your accounting system, such as QuickBooks or Xero. Claude's job under this skill is to surface flags, and the owner makes any changes in the ledger. A related gate covers timing. The skill tells Claude never to run reconciliation on a month that has been filed, and to confirm that the books are still open before pulling any data.